Getting agent-backed systems to interact in an interoperable way over the Model Context Protocol (MCP) is the stated purpose of one group in the MCP community. That body is the Agents Interest Group, abbreviated Agents IG. Anyone sorting MCP community groups by type should file it as an Interest Group, the classification that its charter records.